**Our team uses Claude chat, Cowork, and Claude Code, and I'd like to see the security settings for all three without hopping between screens. Am I right that the new security center puts them together?**

That's correct. The security center, a page in Organization settings that Anthropic released in beta for Claude Enterprise on November 5, 2026, shows Claude's security settings for chat, Cowork, and Claude Code on one page. It also compares those settings with Anthropic's configuration best practices, so an organization sees how its own configuration lines up with what Anthropic recommends across the three products.